Fallback betas come in four names: `server-side-fallback-2026-06-01`, `server-side-fallback-2026-07-01`, `fallback-credit-2026-06-01` and `fallback-credit-2026-07-01`. For fallback credit on Claude Platform, where a retry redeems a token from a refusal, one of them goes on the request that might be refused and one on the retry, and the two may differ. All four put the token fields on a refusal. The object form and the `usage.fallback_credit` outcome come with `fallback-credit-2026-07-01` alone.